"Which of these tickets can I automate?" asks a developer at a 3D printing service, looking at a backlog about Claude's tool access in Slack. The tickets concern Claude Tag Bundles, named sets of access that Claude uses in a channel or workspace. The Claude Tag API, a beta limited to Claude Enterprise organizations, covers some of the work, and claude.ai covers the rest.

The ticket asking for a new Bundle for the resin team goes to an organization owner or Claude Tag admin, who creates it in claude.ai. So does the ticket to delete an obsolete Bundle, since deletion is possible only there.

The remaining tickets suit a script. The API attaches and detaches Bundles, and it changes parts of an existing one, including instructions for Claude, GitHub repositories, the plugins that the Bundle loads, credentials for outside services, and allowed and blocked domains.